**How the Documentation Gap Check reports its results**

In the Prior Authorization Review skill from the anthropics/healthcare repository, the Documentation Gap Check (Step 6 of the Intake & Assessment subskill) identifies documents that the coverage policy requires but the clinical data lacks. When such gaps exist, the skill tells Claude to inform the user and list every gap along with its criticality level and its specific request. Claude is also instructed to note that medical necessity can still be assessed if the gaps are non-critical.